A support lead is tired of watching misleading help pages stay live for weeks after customers flag them. He wants a real example of a documentation correction going through an automated review process, including where a human came in.

Anthropic described one when it announced Claude Ship, its pull request review, fix, and approval product, on November 23, 2026. A customer was confused because Anthropic's Analytics API documentation implied that an Admin key could pull Pro and Team usage. A product manager asked Claude Tag whether a fix was in flight, and Claude Tag opened one.

Three checks followed. Code Review found nothing blocking, a docs reviewer signed off, and Claude Approvals, the agent that applies the team's approval policy, passed. By Anthropic's account, the fix merged that same evening.